**How to benchmark pay for one role with /comp-analysis**

The `/comp-analysis` skill belongs to the HR plugin (`human-resources`) in Anthropic's knowledge-work-plugins repository. It accepts a single-role question, uploaded comp data (a CSV or pasted comp bands), or an equity modeling request such as a refresh grant over a vesting period at a given stock price. These steps cover the single-role case.

1. **Ask about a role in a place.** The skill's own example is "What should we pay a Senior Software Engineer in SF?"

2. **Always give the location.** The skill advises naming one whenever you benchmark, because San Francisco, Austin and London are very different markets.

3. **Think through the five key variables.** They are role (function and specialization), level (individual contributor, or IC, levels and management levels), location (geographic pay adjustments), company stage (startup vs. growth vs. public) and industry (tech vs. finance vs. healthcare).

4. **Know where the figures will come from.** When a tool is connected for the placeholder `~~compensation data`, the skill tells Claude to pull verified benchmarks. Without one, Claude is told to use web research, public salary data and whatever context you provide.

5. **Read the percentile bands.** The skill instructs Claude to give bands at the 25th, 50th, 75th and 90th percentiles for base, equity and total compensation, and to include location adjustments and company-stage context.

6. **Check the caveats.** Whether or not a connector supplied the data, Claude is told always to note how fresh the data is and what limitations its sources have.